Showing a prospect that a real person read their message matters more than anything else in a first reply, according to Anthropic's Small Business plugin. The way to show it is to lead with the answer to what was asked. In one made-up example, a prospect asks whether the business handles multi-building portfolios and what it costs, and the reply opens with "Yes — we cover multi-building portfolios on a single service plan" before turning to pricing. Answering the actual question first is the shared rule of the plugin's speed-to-lead skill.